**Token counting as an ingestion gate**

Token counting measures how many tokens a piece of input amounts to. In Claude API cost optimization it serves as an ingestion gate, meaning a size check applied at the point where content enters the application. It is the lever for workloads that accept unbounded user-supplied input, where the cost comes from users being able to submit material of any length.